Checking from a terminal which Plugins a Claude Tag Bundle holds takes a single curl command against `api.anthropic.com`. Set `BUNDLE_ID` to the Bundle's identifier, which starts with `capp_`, set `ANTHROPIC_API_KEY` to the key, and run:

```bash
curl https://api.anthropic.com/v1/organizations/claude_tag/bundles/$BUNDLE_ID/plugins \
    -H 'anthropic-version: 2026-10-21' \
    -H 'anthropic-beta: experimental-claude-tag-2026-10-21' \
    -H "Authorization: Bearer $ANTHROPIC_API_KEY"
```

The command performs a GET request on the Claude API's beta endpoint named Get Bundle Plugins.